**Q: If I pick quick start in commercial-legal, I believe I can later fix one part without sitting through the entire interview. True?**

True. On the quick start path, the cold-start-interview skill in Anthropic's commercial-legal plugin asks only Part 0 (role, practice setting, integrations) and the playbook side. It writes the config with `[DEFAULT]` markers on everything else. Its closing message notes that when a skill's output feels off, the cause is usually a default you should tune.

To redo a single part, run:

```
/commercial-legal:cold-start-interview --redo <section>
```

To do the whole interview at any time, run:

```
/commercial-legal:cold-start-interview --full
```